**Handoff memo: the Friday review of our Claude Managed Agents sessions**

You are taking over the weekly review. It happens entirely in the Console session viewer (sidebar: Managed Agents, then Sessions), so confirm that you have the Developer or Admin role, since access is limited to those two.

*Pick the sessions.* The session list can be filtered by status or by created, and searched by ID. I filter on created to get the week's runs. The columns are ID, name, status, agent, input and output tokens, and cost. I open the rows whose tokens or cost stand out among others from the same agent.

*For multiagent sessions, look per thread.* The timeline minimap draws one lane for each thread. Then open the Inspector side panel and choose its Threads tab, which lists every thread's status, context size and cost. The tab charts context size for the current thread only, so switch threads there to see another thread's chart.

*Check inputs and outputs.* The Inspector's Resources tab shows what a session mounted and produced:
- mounted files and repos
- memory stores, with per-session memory changes
- files in `/mnt/session/outputs`
- skills under `/workspace/skills`

I read the memory changes to see what the session wrote to a store, and I confirm that the deliverable is among the output files.

*Write it up.* For each session you flag, note its ID, the thread that drove the cost if there were several, and anything unexpected among its resources.